An agricultural co-op's soil-report plugin was started from a command-line project template, which drops a small converter program into `bin/` at the project root. Everything else in the plugin is tidy, yet publishing it to the co-op's Claude Enterprise organization returns `400`.

The Plugins API accepts no file under a top-level `bin/` directory, whether the upload creates a plugin or adds a version. The rule covers every file in that directory, so a leftover text file there counts as much as the converter does. The fix is to keep executables in another directory, for example `tools/`, update whatever in the plugin refers to them, and upload again.

A marketplace validation report flags the same layout for synchronized content: the plugin appears in `plugin_errors` with the code `marketplace_sync_bin_directory_not_allowed`.